**Request hooks in the self-hosted Agent Proxy**

Anthropic's self-hosted Agent Proxy forwards requests from sessions, and Anthropic checks those requests. A request hook lets the operator of the proxy apply rules of their own before that check takes place.

The hook is optional. It is a single executable with the fixed name `request`, kept in the folder named by the `SELF_HOSTED_AGENT_PROXY_HOOKS_DIR` environment variable. It can be a program or a script, provided that a script's interpreter is present on the proxy's machine. Because there is only one hook, all rules live in that file, and the hook chooses which to apply by looking at the request's host.

Coverage is broad. The proxy runs the hook for requests to every host except `api.anthropic.com`, whatever the port, and that includes IPv4 addresses and plain HTTP requests. Each connection that the hook covers is decrypted by the proxy. A tunnel on a port other than 443 is treated as plain HTTP unless the client begins it with a TLS handshake.

The exit code is the hook's verdict. Exit 0 passes the request, and Anthropic then checks it as it would with no hook; the hook may exit without reading all of standard input. Exit 2 blocks the request: the session gets a 403 whose body is the text the hook wrote to standard error, and that body is empty if nothing was written there. Standard output is ignored in both cases. Exit 3 lets the hook write the response itself.

None of these answers modifies the request. A hook cannot add credentials, alter headers, or redirect the request to a different destination.